**Sending version, beta and workspace values when listing runs**

A call that lists Managed Agents deployment runs (beta) can carry a version string, beta values and a workspace ID, each in a request header of its own. On `GET /v1/deployment_runs` these are `anthropic-version`, `anthropic-beta` and `anthropic-workspace-id`, and all of them are optional. This request to Claude Platform on AWS includes all three:

```bash
curl https://aws-external-anthropic.$AWS_REGION.api.aws/v1/deployment_runs \
    -H 'anthropic-version: 2026-10-21' \
    -H 'anthropic-beta: managed-agents-2026-04-01' \
    --aws-sigv4 "aws:amz:$AWS_REGION:aws-external-anthropic" \
    --user "$AWS_ACCESS_KEY_ID:$AWS_SECRET_ACCESS_KEY" \
    -H "x-amz-security-token: $AWS_SESSION_TOKEN" \
    -H "anthropic-workspace-id: $ANTHROPIC_AWS_WORKSPACE_ID"
```